**Q: I went looking for a create schema for Kanban boards in Canopy and found nothing. How are boards and their columns modeled?**

Boards have no Create schema in the Canopy build plan, found in Anthropic's archived riv2025-long-horizon-coding-agent-demo repository. A column, `BoardColumnSchema`, has an `id`, `name`, `statusCategory`, `sortOrder`, an optional non-negative integer `wipLimit` and an optional `color`. `BoardSchema` carries a `name` defaulting to `'Board'`, its `columns`, an optional `filterQuery` and `swimlaneBy`, which is `'none'`, `'assignee'`, `'epic'` or `'priority'` and defaults to `'none'`. Unlike the project, issue and sprint updates, which use Zod's `.partial()`, the board update is written out by hand:

```typescript
export const UpdateBoardSchema = z.object({
  name: z.string().optional(),
  columns: z.array(BoardColumnSchema).optional(),
  filterQuery: z.string().optional(),
  swimlaneBy: z.enum(['none', 'assignee', 'epic', 'priority']).optional(),
});
```